**`aws` isn't on PATH on our machines. Can I tell Claude Desktop where it is?**

Yes, use `inferenceBedrockAwsCliPath`. In Claude Desktop on 3P with Amazon Bedrock, this string key holds the absolute path to the `aws` executable. It has been available since version 1.13576.0. If you leave it unset, the app finds the executable on PATH.

In the in-app configuration window, the setting is called **AWS CLI path**. It is an optional field for the named-profile approach (**Credential kind** set to **Cloud vendor profile**), which requires AWS CLI v2 on each device. The field is hidden for a bearer token and for in-app AWS sign-in, which needs no AWS CLI.